The Lattice plugin for Claude, a performance-management plugin on the Claude marketplace, includes five tools whose names concern people and the organization. They are the first five of the 20 tools on its listing and appear in this order:

```
whoami
find-employees
find-reports
find-ancestors
list-departments
```